**Decision Guide: Does the Productive Connector for Claude Fit Your Setup?**

**Does your agency run on Productive?** The connector is built for it. Productive's Claude marketplace listing calls it an agency management platform that brings sales, projects, resourcing, time tracking, budgeting and invoicing together in one place.

**Will each person sign in separately?** That is the connector's access model. Users connect individually, each with their own Productive login, and a connection authorizes access only to the account used.

**Do you work in more than one Productive organization?** Plan around the limit that one connection covers one organization at a time.

**Do you want to check the tool list first?** The listing names 17 tools, which can be reviewed by their leading verb.

- Names that begin with a verb of change or action: `create_resource`, `update_resource`, `delete_resource` and `perform_action`.
- Names that begin with "search": `search_resource`, `search_records`, `search_project_data` and `search_organization_data`.
- Names that begin with "query": `query_resources` and `query_report`.
- Names that begin with "describe": `describe_resource` and `describe_report`.
- Names that begin with "load": `load_resource` and `load_skills`.
- The remaining three: `get_current_person_and_organization`, `read_file_from_url` and `productive_domain`.

Counted another way, seven of these are resource tools, two are report tools (`describe_report` and `query_report`), and eight belong to neither group.